Sizing the damage from history edits on a Claude model with preserved thinking calls for results grouped by conversation instead of by request. After replaying captured Claude API traffic, the script `drop_block_probe.py` summarizes each conversation with three items. The patterns seen describe the kinds of mismatch. The turn of the first break appears as `first_break_turn`. The count of reasoning turns that the conversation lost appears as `distinct_dropped_blocks`.